An archivist named Rosalind feeds scanned letters and long reports into a cataloguing tool that her museum's developer wrote. The tool sizes each upload before sending it to Claude, and a few items come back labelled only "failed."

That sizing step uses the Claude API's Token Count endpoint, `POST /v1/messages/count_tokens`, which suits the job because it counts tokens for images and documents as well as text, without creating a Message. Two of its error codes concern documents and media: `document_text_limit_exceeded` and `media_processing_failed`. Both come with HTTP status 400.

To give Rosalind something more useful, the developer reads `error.details.error_code` from the response body and displays whichever code appears beside the item. The status number alone would look identical for the two cases.